Lena put her company's Claude sign-in service behind an AWS internal dual-stack load balancer and assumed "internal" was enough. Developers running `/login` in Claude Code get:

```
Gateway hosts must be on your organization's private network; <host> resolves to the public (or unrecognized) address <ip>
```

Before signing in to a Claude apps gateway, Claude Code checks each address the gateway's hostname resolves to and requires every one to be private. One public address fails the check. Dual-stack names are a common cause, and AWS internal dual-stack load balancers return public-range AAAA addresses.

Lena needs the name to resolve only to private addresses on developer machines. She can drop the public-range record or serve a separate internal-only DNS name. If the address were public space that her organization owns and uses internally, she would declare that block in `gatewayInternalNetworks` instead.